**Q: If our identity provider rotates its signing keys, does the federation issuer we defined in Terraform keep up?**

That depends on how the issuer gets its keys. Inline keys set in the `jwks` attribute of a federation issuer rotate only when you change the Terraform configuration, so keeping them current is your job. Avoid them, and let the issuer find its signing keys through OIDC discovery.

With Anthropic's Terraform provider on the Claude API, this GitHub Actions issuer sets no `jwks` and gets its keys from discovery:

```hcl
resource "anthropic_federation_issuer" "github" {
  name       = "github-actions"
  issuer_url = "https://token.actions.githubusercontent.com"
}
```

If your organization already has a GitHub Actions issuer, import it into Terraform rather than creating another.